**Server-side fallback models for Claude Sonnet 5.6**

Server-side fallback retries a refused request on another model. For requests that Claude Sonnet 5.6 refuses, the retry can run on Claude Sonnet 5.5 in addition to Claude Sonnet 5. The feature is in beta on the platforms that support it. If you name your own fallback models, `claude-sonnet-5-5` is an ID that you can add to the list.